**Decision guide: does the Mojo — Pocket Capture connector fit your operation?**

Mojo — Pocket Capture is a connector for Claude that works with the leads and capture setup a user holds in Pocket Capture. Four questions help in deciding whether to add it.

**Are you the intended user?** The listing says that the connector is built for an operator who wants more leverage over their pipeline, not more process.

**Can it alter your lead data?** According to the listing, the connector is read by default, and each tool that touches data is read-only.

**Whose information does it reach?** The listing's claim is that it only ever sees your own captured leads and setup, never anything else.

**Does the tool set cover your needs?** There are 16 tools. Sorted here by the way their names are formed, they are:

- Four that begin with `list`: `list_capture_points`, `list_drafts`, `list_forms` and `list_tasks`.
- Three that begin with `get`: `get_creation_contract`, `get_draft` and `get_lead`.
- Two that begin with `capture`: `capture_point_stats` and `capture_velocity`.
- Seven others: `create_draft`, `data_quality`, `plan_for_goal`, `search_leads`, `setup_health`, `unused_capabilities` and `who_to_follow_up`.

The name `create_draft` fits with the read-by-default claim as the listing frames it. The connector may propose capture forms and capture points, but those proposals are drafts in Pocket Capture that wait for your review and approval before going live.